Hannah has asked Claude to rework the checkout screen of her shop's iPhone app and to fix a misaligned button. Reading the code changes doesn't tell her whether the result looks correct.

Claude Code Desktop on macOS can show her through the iOS Simulator pane, a public beta that streams a simulated iPhone or iPad beside the conversation. How she words the request matters. If it is about seeing the app, such as "does the new screen look right?", Claude starts a simulator before beginning the work. Once Claude has fixed a bug or changed a screen, Hannah should ask it to verify the change. For the button, she follows the fix with a message asking Claude to check it in the simulator, and she watches as Claude taps through the app and reads the screen.